**Q: Empty `end_turn` replies from Claude persist. My retry loop does nothing. Fix?**

Retrying without modification won't help, because the turn has already been determined complete. First fix the message structure: send tool results with no text block right after them. If empty Messages API responses continue, use a continuation prompt as a last resort, placed in a new user message. In Python:

```python
def handle_empty_response(client, messages):
    response = client.messages.create(
        model="claude-opus-5-6", max_tokens=1024, messages=messages
    )
    if response.stop_reason == "end_turn" and not response.content:
        messages.append({"role": "user", "content": "Please continue"})
        response = client.messages.create(
            model="claude-opus-5-6", max_tokens=1024, messages=messages
        )
    return response
```

The condition detects a finished turn with no content. Don't use this prompt if you use async tools and a tool call is still running.